**How long to wait on a plugin scan before escalating**

Escalation to support makes sense only after your own deadline has passed several times with no change. A single missed deadline, for instance one 15-minute window, calls for another check later. Uploading identical files is not a valid response at any of these points. If one of the later reads shows something new, such as `errored` or `completed` with `fail`, follow the steps for that result. These rules cover a plugin version whose `content_scan` in the Plugins API stays at `processing`.